The cookbook-audit skill in the anthropics/claude-cookbooks repository makes the introduction a required part of every Anthropic Cookbook. It must contain a problem hook of 1-2 sentences, a statement of why the problem matters in 1-2 sentences, and 2-4 bulleted learning objectives introduced with "By the end of this cookbook, you'll be able to...". Objectives use action verbs such as Build, Implement or Deploy, are specific about capabilities, and include context or constraints. One sentence on broader applications is optional.